Set `refresh.token_endpoint` carefully when creating an `mcp_oauth` vault credential in Claude Managed Agents (beta), because the field is fixed from then on. Its value has to be the token endpoint of the same OAuth flow that issued the refresh token. Anthropic directs all refresh requests for the credential to that URL. A Slack credential might use `https://slack.com/api/oauth.v2.user.access`.